Marta runs support operations for a furniture retailer and wants Claude to answer questions from the company's own help articles. She signed up with Anthropic, pasted in one key, and assumed that was all the notebook needed.

The notebook she is following is the Claude Cookbook guide "Retrieval augmented generation" (published July 2, 2024). Retrieval augmented generation (RAG) lets Claude draw on an internal knowledge base to answer domain-specific questions. The guide relies on two providers: Anthropic for Claude and Voyage AI for embeddings. Marta therefore needs a second API key, issued by Voyage AI. The Python setup puts both keys into environment variables:

```python
import os
os.environ["VOYAGE_API_KEY"] = "VOYAGE KEY HERE"
os.environ["ANTHROPIC_API_KEY"] = "ANTHROPIC KEY HERE"
```

The strings on the right are placeholders. Marta replaces "ANTHROPIC KEY HERE" with her Anthropic key and "VOYAGE KEY HERE" with her Voyage AI key.